Before a member of a Claude Team or Enterprise organization can let Claude work with an outside service such as a calendar, someone else has to act. The person with that job is an Owner, who adds the service's connector for the whole organization. Members aren't connected automatically at that point: they then connect with their own account. This Owner-first, member-second order is how connectors, Claude's links to outside apps and services, are added on those two plans.